To find out how fast a subtitle-free lecture archive can be turned into study notes, a university developer writes a script that fires more and more calls at the Claude API until something gives. He plans to note the breaking point and use it as his ceiling.

The experiment is unnecessary, because the numbers can be looked up. The Claude Console has a Rate limits page:

`https://platform.claude.com/spending/rate-limits`

Rate limits are the maximum requests per minute (RPM) and tokens per minute (TPM) that the API allows, and they come from the organization's usage tier, the level that it is placed on automatically. He opens the page and sets his note-generation job to stay within both figures.

An organization can move to a higher tier over time, so the page is worth reopening before a large run. The monthly cost cap is a different limit, shown on the Spend limits page.